**I run a small shop and ship maybe a parcel at a time. Is the Shippo connector for Claude only meant for big sellers, and whose account does it use?**

It isn't limited to big sellers. The Shippo connector, listed in the Claude marketplace, describes itself as "Multi-carrier shipping, from a single package to high volume," so one parcel falls within its stated range just as large volumes do. Everything it does runs against your own Shippo account. When Claude compares rates across USPS, UPS, FedEx, DHL, and the other carriers, buys a label, or tracks a package through the connector, the account involved is yours.